**Q: Who controls Explore in a Claude Team or Enterprise org? Can an Admin manage it?**

An Admin can manage part of it. On Claude Team and Enterprise plans, the permissions for Explore, which is in beta, are split. Featuring or removing artifacts on Explore is open to Admins, Owners and the Primary Owner, so an Admin can curate which artifacts are featured and take artifacts off. Turning Explore (beta) on or off is limited to Owners and the Primary Owner, and so is viewing Explore usage. An Admin who wants usage figures or wants the feature switched off has to go to one of them. Users hold none of these three permissions.